**Why is `refresh` null when my credential has a refresh token?**

*I assumed the Claude API's beta `mcp_oauth_validate` endpoint always exercises the refresh token. My vault credential shows `has_refresh_token: true`, yet `refresh` is `null`.*

The `refresh` field describes the refresh-token exchange attempted on a 401, so it is not filled in on every validation. It is null whenever no refresh was attempted, and a `"valid"` result with `has_refresh_token: true` and `refresh: null` is a normal response. When `refresh` is present, it contains a `status` and an `http_response`. That `http_response` is the captured error response from the token endpoint, and it is populated only when the refresh `status` is `failed`. For other outcomes, don't expect any response details there.